Fatima administers Claude Enterprise for a consultancy and is tired of clicking through settings each time colleagues ask for a tool. She wants one terminal command that says yes.

The Admin API's Approve Connector Request endpoint enables the directory connector and approves every member waiting on it. It is a POST with no body, authenticated with an Admin API key that has the `write:connector_requests` scope. `$DIRECTORY_CONNECTOR_ID` is the directory listing's ID, prefixed `mcpd_`.

```bash
curl https://api.anthropic.com/v1/organizations/connector_requests/$DIRECTORY_CONNECTOR_ID/approve \
    -X POST \
    -H 'Content-Length: 0' \
    -H 'anthropic-version: 2026-10-21' \
    -H 'anthropic-beta: ce-connectors-2026-09-16' \
    -H "Authorization: Bearer $ANTHROPIC_API_KEY"
```

The Connectors API is in beta, and omitting the beta header returns `404`. It is unavailable to Claude Platform (Claude Console) organizations and to organizations with HIPAA readiness enabled.